Marta runs the booking system for a small sailing school. She draws each customer's receipt by hand with layout code and wants to describe the document in words instead. Anthropic's `pdf` skill, one of the Claude Skills available in beta through the Claude API, fits this. A skill handles the format-specific work, and Claude creates the file in its code execution environment. The Claude Cookbook notebook "Introduction to Claude Skills" (October 14, 2025) makes the call with the Anthropic Python SDK, version 0.71.0 or later, and defaults to `claude-sonnet-4-6`. Here `client` is an `Anthropic` client:

```python
pdf_response = client.beta.messages.create(
    model="claude-sonnet-4-6",
    max_tokens=4096,
    container={"skills": [{"type": "anthropic", "skill_id": "pdf", "version": "latest"}]},
    tools=[{"type": "code_execution_20250825", "name": "code_execution"}],
    messages=[{"role": "user", "content": "Create a simple receipt PDF for one sailing lesson, total $80.00"}],
    betas=["code-execution-2025-08-25", "files-api-2025-04-14", "skills-2025-10-02"],
)
```

The `container` parameter selects the skill, and the code execution tool is required.